# Annotated Listing: Reloading a Saved Prompt for an Evaluation Run in Go

An evaluation harness written with the Anthropic Go SDK saves each Messages request as JSON so that the same request can be sent again later. The listing below restores one faithfully.

```go
import "github.com/anthropics/anthropic-sdk-go/v2/packages/param"

b, err := json.Marshal(original) // (1)
if err != nil {
	panic(err)
}

var params anthropic.MessageNewParams
if err := params.UnmarshalJSON(b); err != nil { // (2)
	panic(err)
}
param.SetJSON(b, &params) // (3)

b2, _ := json.Marshal(params)
fmt.Println(string(b) == string(b2)) // (4) true
```

**(1)** `original` is a `MessageNewParams`. Types with `Param` in their names are built for outgoing requests, and marshaling them to JSON is reliable.

**(2)** Decoding is where support is partial. `UnmarshalJSON` populates the fields so the harness can read them, for instance to log which model a case uses. Relying on this step alone risks silent loss on re-encoding: keys the struct does not define, unknown variants of most unions, and explicit nulls on fields that are not `param.Opt[T]` can all drop out with no error.

**(3)** `param.SetJSON` takes the raw bytes first and a pointer to the struct second. It needs SDK v1.20.0 or later. From this line on, the SDK sends the attached JSON instead of the body fields of `MessageNewParams`, so assigning a new `MaxTokens` afterward does not alter the request.

**(4)** The comparison prints `true` because `params` now marshals to the stored bytes and not to its fields.

This sequence fits whole requests. A value that is itself a union, such as one `MessageParam` or `ToolUnionParam`, must skip step (2): once `UnmarshalJSON` fills a variant, that variant is what the SDK sends.